**Q: Does it actually matter if auto mode's server-side review doesn't reach Claude Code sessions on our self-hosted runners? I figured they'd behave the same either way.**

It can matter. Without the server-side classifier review, a Claude Code session in auto mode on a self-hosted runner can do any of these:

- stop to ask for approval,
- have actions denied,
- fall back to classifier requests that some accounts are billed for.

So the effect can show up both in how sessions proceed and, for some accounts, on the bill. To find out whether the review reaches your sessions, run a test session in auto mode and search the runner's log for `auto mode server check`. That check requires Claude Code v2.1.341 or later on the runner and in the session. Self-hosted environments are in public beta on Team and Enterprise plans.